Arjun maintains a Claude prompt that categorises expense receipts for a small accounting practice. His notes show the same two mistakes every week: client lunches filed as travel, and software subscriptions filed as office supplies. The samples in his prompt were borrowed from a product-review project, plus one easy taxi receipt that never caused trouble.

Two practices for examples in a Claude prompt, meaning sample input/output pairs that guide its responses, apply here. Examples should address the most common failure cases, and they should stay relevant to the specific task.

Arjun removes the product-review samples because they have nothing to do with receipts. He then adds a client lunch receipt and a subscription receipt, each in `<sample_input>` tags with the correct category in `<ideal_output>` tags, so that Claude sees his two recurring failures handled correctly.